Five members of a string ensemble are standing outside a rehearsal hall in Denver with their instrument cases. Their manager needs to see which kinds of hired car are available to the concert venue, what each costs, and how soon each can arrive.

The Uber plugin for Claude shows the available ride options for a trip between two US locations. Its marketplace listing names UberX, UberXL, Comfort and Black as examples of these options. Alongside them, the plugin shows pricing, estimated arrival times and product details. The manager gives the rehearsal hall as the pickup and the venue as the dropoff, and can then read the price, arrival estimate and details for each available Uber option before choosing one for the group.